Because a Client ID Metadata Document alone does not stop someone from impersonating a `localhost` URL, an authorization server has to make the redirect destination visible while authorization takes place. The Model Context Protocol (MCP) authorization specification of 2026-07-28 sets this at the MUST level for servers that implement these documents. The value that has to be shown, and shown clearly, is the hostname of the redirect URI.